**Annotated log: a grant proposal that took three requests**

This log follows a client that handles Resumable Messages (beta) on the Claude API without SDK help. The feature spreads a single assistant turn over multiple requests, linked by a resumption token. The user asked for a long grant proposal.

**Request 1.** Sent with the `anthropic-beta` header `resumption-2026-10-08`, the user's message, and a `resumption` field of type `enabled`.

**Response 1.**
- `stop_reason`: `max_tokens`
- `content`: one complete thinking block
- `incomplete_content`: an `incomplete_text` item with the start of the proposal
- `stop_details.resumption`: type `available`, along with the first token

The client stores the thinking block and the token. It does not send the `incomplete_text` item back.

**Request 2.** The same request as before, now with an assistant message that holds the thinking block, and with the first token in `resumption`.

**Response 2.** The proposal is large compared to `max_tokens`, so the turn pauses again with `stop_reason` `max_tokens` and a second token. Any blocks completed in this response would be added to the assistant message. In this run the text block is still unfinished, so there is nothing to add.

**Request 3.** The same request again, carrying the second token instead of the first.

**Response 3.** The text block arrives whole, and `stop_reason` is `end_turn`, which ends the loop.

**Assembled turn.** The client builds the result from the complete blocks of each response: the thinking block from response 1 and the text block from response 3. Had the proposal been finished after one resuming request, the turn would have paired the first response's thinking block with the second response's text block.